`id` on the `anthropic_beta_claude_tag_slack_channel` data source, part of the public beta Anthropic Terraform provider, is an optional string holding the identifier of a Slack channel set up for Claude Tag. The value starts with `slch_`. It differs from the identifiers that Slack assigns, which appear separately in the read-only `slack` attribute.

```hcl
data "anthropic_beta_claude_tag_slack_channel" "example" {
  id = var.channel_id # starts with slch_
}
```